The interview-prep skill in Anthropic's human-resources plugin tells Claude to define 4-6 key competencies for the role being filled. It offers four examples of such competencies: technical skills, communication, leadership and problem-solving. This step is the "Role Competencies" component, which the skill lists first among the parts of an interview plan.